**Q: Writing the parser for Linked billing link status. What should it do with a null status, or a type my code has never seen? Assume unlinked?**

No, call it unknown. In Claude Platform OAuth Linked billing (beta), you check whether a customer is linked with `GET /v1/user_profiles/{id}`. If `connection_status` is `null`, or its `type` is a value you don't recognize, record the status as unknown instead of mapping it to linked or unlinked.

The revocation reason has its own fallback. When `last_revoked_reason.type` holds an unfamiliar value, handle it as `other`. Your parser needs two default branches, then: unknown for the connection status, and `other` for the reason. Endpoints, parameters, and behavior can change during the beta.